**Is there a way to tell which repo a Claude Code session was working in from the telemetry?**

Set `OTEL_METRICS_INCLUDE_REPOSITORY` to `true`. Claude Code then tags its OpenTelemetry metrics and events with `vcs.*` attributes, which identify the repository of the session. Without the variable those attributes aren't sent, because they are excluded by default.

```bash
export OTEL_METRICS_INCLUDE_REPOSITORY=true
claude
```

Check your version first: the variable requires Claude Code v2.1.269 or later. If the `vcs.*` attributes don't appear after you set it, an older install is one thing to rule out.